**Can you walk me through what self-hosted Claude Managed Agents does to get a gateway credential under `oauth_exchange`? I'm drawing up the sequence for our team.**

The flow has one mandatory step and one optional step.

1. The server calls your HTTP callback at `inference.credentials.assertion.url` (`CMA_INFERENCE__CREDENTIALS__ASSERTION__URL`), which returns a signed assertion. That URL is required, and so is `inference.credentials.assertion.auth.type`, which sets how the server authenticates to the callback (`mtls` or `bearer_file`).
2. If you configured the `inference.credentials.exchange` group, the server trades the assertion for a token at the OAuth endpoint in `inference.credentials.exchange.token_url`.

The `exchange` settings are optional as a group. Leave them out, and the gateway receives what the callback returned. These settings apply only with `inference.provider: gateway` and `inference.credentials.supplier: oauth_exchange`.